Claude Managed Agents cloud sandboxes with `limited` network access faced tighter rules from the Claude API starting December 15, 2026. The API began rejecting more of the calls coming from these sandboxes. One example is a call made with another organization's API key or token. The errors reach sandboxes in stages, so they do not appear everywhere at the same moment.